Ingrid works in finance at an architecture firm where three departments build tools on the Claude API, each in its own workspace. She must bill each department for its share, and so far she has split the total evenly, which the smallest department keeps disputing.

Cost analysis with the Claude Usage & Cost Admin API replaces that guess with data. It can retrieve detailed cost breakdowns by service type, monitor spending trends across workspaces, and feed reports for finance and chargeback scenarios, where each team is charged for what it spent. Since the departments map to workspaces, the expenses can be allocated accordingly.

A developer on her side calls the Cost API, which returns financial data in USD, using an Admin API key from the Claude Console. Priority Tier costs are the exception: they follow a different billing model and never appear in the cost endpoint.